**Spam and airdrop tokens that TRES holds and DeBank omits**

HEX and ASCZBR are examples of spam or airdrop tokens that can sit in a TRES Finance wallet record while DeBank filters them out. Tokens of that kind are the typical reason an asset turns up in TRES with no DeBank counterpart. That explanation is the claim of tres-asset-balance-validation, a skill in the TRES Finance plugin for Claude Code, whose report labels these assets Missing.